**Q: Quick check: the Process Street integration for Claude has a tool for assigning tasks, not just listing them, correct?**

Correct. The tool is called `assignTask`, and it is one of six task tools shown on the Process Street listing in the Claude marketplace. The other five are `listTasks`, `getTask`, `listTaskAssignees`, `listTasksByWorkflowRun` and `listWorkflowTasksByWorkflow`. The last two names are easy to confuse: `listTasksByWorkflowRun` ends in "WorkflowRun", while `listWorkflowTasksByWorkflow` ends in "Workflow". These six task tools are part of the 24 tools that the Process Street integration lists, and its description separately says that you can check task status and complete tasks.